Whether curl could reach a host depended on having bash as an ancestor, in a check by the openshell-policy project in Anthropic's claude-quickstarts repository. It ran on NVIDIA OpenShell 0.1.2, on Linux x86-64 with Docker Engine 29.9 and `require_binary_identity:true`. Curl as a child (`bash -c 'curl …; true'`) or grandchild of bash was allowed, as was bash's own `/dev/tcp` connection. Denied were plain `curl`, `sh -c 'curl …; true'`, and the two forms in which curl replaces bash, `bash -c 'curl …'` and `bash -c 'exec curl …'`. The rule under test listed only `/usr/bin/bash`.